**Preserved thinking and application-supplied context**

Preserved thinking stays valid when a Claude API application handles context in three consistent ways. It builds `system` and the first message once, then resends them unchanged. It states an updated value, such as a date or branch, only when the value changes, and leaves that statement where it was added. It stores any context that its code inserted together with the message that received it. Skipping the last step means the next request puts different content in front of the same thinking. These habits apply on models with the feature, such as `claude-mythos-5-2`.